**Sign-in halted by a failed `GET /v1/models` call**

Sign-in to the Claude for M365 add-ins can stop with an error because the organization's LLM gateway didn't answer `GET /v1/models`. An IT team investigating a 404 Not found error on a gateway should therefore confirm that the gateway responds to that request. The rule holds for gateways configured with this setting:

```
gateway_api_format: anthropic
```